The `delete` operation for Bundle credentials in the Claude Tag API (beta, Claude Enterprise only) is permanent. After a credential is removed from a Claude Tag Bundle, where it let Claude call an outside service from Slack, no undo exists. Restoring the access means adding the credential again, and that requires your own copy of the secret.